# Test plan: outcomes that a Claude web search integration should cover

An application that adds the web search tool to Claude Messages API requests needs fixtures for more than the successful case. The fixtures below exercise the branches that a response parser meets.

**Fixture A: results found.** The `content` of the `web_search_tool_result` block is a list of `web_search_result` items. Assert that the search count is read from `usage.server_tool_use.web_search_requests`, which is reported next to `input_tokens` and `output_tokens`.

**Fixture B: nothing matched.** Here `content` is an empty list. The search succeeded, so assert that no error is recorded.

**Fixture C: tool error.** The HTTP status is 200, and `content` is one object instead of a list:

```json
{
  "type": "web_search_tool_result",
  "tool_use_id": "srvtoolu_a93jad",
  "content": {
    "type": "web_search_tool_result_error",
    "error_code": "request_too_large"
  }
}
```

Repeat this fixture for every `error_code`:

| Code | Condition |
|---|---|
| `too_many_requests` | The rate limit was exceeded |
| `invalid_tool_input` | The search query parameter was invalid |
| `max_uses_exceeded` | The maximum number of web search uses was exceeded |
| `query_too_long` | The query was over the maximum length |
| `request_too_large` | The search request was too large, typically from a long domain filter list |
| `unavailable` | An internal error occurred |

**Fixture D: search not yet run.** A client tool is one that the application executes itself. When Claude calls web search and a client tool in the same group of parallel tool calls, the response has `stop_reason: "tool_use"` and the API holds off on the search. Assert that the application returns the client tool results and expects the search to run in the next request.